Film productions at a small studio get their budget codes at wrap, when an accountant labels each claude.ai project. The developer's cost report then shows weeks of script-breakdown work with no code at all.

The order of steps is the cause. A project tag is a label on a claude.ai project, with a key such as `cost_code` and a value such as `CC-4410`. In Usage and Cost Analytics API reports, usage counts toward the value that its project had when the usage occurred. Setting, changing or removing a tag doesn't move earlier usage, so work done before labeling stays under `null`. The studio should tag each project before anyone starts working in it, either in claude.ai or through the Admin API as part of production setup. Reports by project tag are in beta, for Claude Enterprise organizations with access to project tags.